An internal help desk bot has a dashboard that should show how many internet lookups each conversation triggered. The developer currently guesses by scanning replies for phrases such as "I'll check."

The Claude Messages API reports the number directly. In a streamed response that uses the web search tool, the `message_delta` event near the end includes a `usage` object, and the count is at `usage.server_tool_use.web_search_requests`:

```sse
event: message_delta
data: {"type":"message_delta","delta":{"stop_reason":"end_turn","stop_sequence":null},"usage":{"input_tokens":10682,"cache_creation_input_tokens":0,"cache_read_input_tokens":0,"output_tokens":510,"server_tool_use":{"web_search_requests":1}}}
```

Here one search was made. The same object lists `input_tokens`, `cache_creation_input_tokens`, `cache_read_input_tokens` and `output_tokens`, so one handler for `message_delta` can log both searches and tokens. The dashboard can add up `web_search_requests` across a conversation's responses and drop the phrase matching.